Is the cache being hit? For Claude API prompt caching, the evidence comes back in the response to each Messages request. A shell script saves the JSON reply in `response`, parses it with `jq` (not `grep` or `sed`, whose regex parsing breaks on quotes, escapes or multi-line content), and reads `usage.cache_read_input_tokens` together with `usage.cache_creation_input_tokens`.

```bash
cache_read=$(echo "$response" | jq -r '.usage.cache_read_input_tokens')
cache_created=$(echo "$response" | jq -r '.usage.cache_creation_input_tokens')
```